"It's in secure storage, so it can stay," reads a comment in the code review for a property-management agent that triages tenant repair requests. The agent runs in a `limited` Claude Managed Agents cloud sandbox (beta), and the team's own Claude API key is saved as a vault credential that its sessions use.

The comment is wrong. Keys from the session's organization, the one that runs the session, and keys from its trusted organizations should come out even when a vault holds them. The order is to move the Claude API calls that still use the key out of the sandbox, then remove the key.

Calls that save vault credentials belong on the team's own machine, CI or servers. Archiving or deleting a vault or vault credential from inside the sandbox to replace it is risky: if that call succeeds, the old credential is unusable even when saving the replacement fails.